Once one invoice is more than 30 days past due, the owner's pulse report identifies that specific invoice instead of only including it in a tally of late payments. Anthropic's Small Business plugin calls this rule the overdue threshold, and it is defined alongside the cash runway, revenue trend and AR aging cutoffs in the business-pulse skill's `thresholds.md`.